Restricted Claude API calls in Claude Managed Agents (beta, header `managed-agents-2026-04-01`) form two groups when they come from a `limited` cloud sandbox. The first group, which includes creating agents and sending session events, fails whichever organization owns the key. The second group, which includes file uploads and reads of memory stores, fails only when the key belongs to an organization other than the session's. A few of the errors apply already, and the rest reach sandboxes in stages from December 14, 2026. The two groups do not cover every call that the API rejects.